Encrypted offline storage is where evidence goes before you delete the stored credentials of a compromised MCP tunnel in Claude Enterprise. It applies only when your security team needs evidence: make one copy first, put it there, and retain it. Everything else is on the deletion list, including each other backup and your own certificate authority (CA) if you deployed one.